A freelance integrator has been hired by a furniture retailer whose support agents work in Zoom. Before quoting the job, she wants one complete list of the calls the support product's API accepts, without reading Zoom's whole documentation tree.

The Zoom plugin has such a list. It is a partner-built Claude plugin for planning, building and debugging Zoom integrations, kept in Anthropic's knowledge-work-plugins GitHub repository. Its rest-api skill includes this reference file:

```
partner-built/zoom-plugin/skills/rest-api/references/contact-center.md
```

The file describes itself as the "Authoritative endpoint inventory for Contact Center." It mirrors the official Zoom API Hub OpenAPI document for that product area, an OpenAPI document being a machine-readable description of an API. She can read each Zoom Contact Center API operation there as a table row giving its method, endpoint, summary and operation ID.